The simplest design that satisfies current requirements, and still leaves a path to future capabilities, is the best architecture for an AI agent system. Getting there means beginning with something simple, measuring everything, and taking on more complexity only where it brings measurable value, so the architecture changes as needs change. That is the position Anthropic takes in its guide "Building Effective AI Agents."